**Driving a display that is larger than the model's limits**

Two steps keep an agent's clicks aligned on a large monitor: shrink each screenshot to fit the Claude model's long-edge and visual-token limits before handing it back, then scale the returned click positions up to screen pixels. Skipping the first step has different results by tool version in the Claude API. Earlier computer tool versions downscale the capture as they would any image. An over-limit screenshot in a `tool_result` is refused outright under `computer_toolset_20260801` for computer use and `browser_toolset_20260801` for browser use.